Your own retained exports are what reveal a change to months-old Access Transparency events on the Compliance API Activity Feed. Pull the same range a second time and compare the two sets; a missing or altered event shows up as a difference. Passing the new export to `axt-verify events FILE` additionally checks it against the transparency log (beta). This work falls to you because the scheduled `axt-verify run` looks back over only 7 days of events and never revisits the full history.